"Shortcut" and "wrong pick" are breaks listed in the break map of Anthropic's single-agent-loop-kit skill. A shortcut follows a fold or merge: the main agent answers from a tool it now holds, where a specialist used to gather more. A plain task in each neighbouring domain catches it, graded on a fact only the full lookup supplies, with two reps or more. A wrong pick follows a fold or an as-tool change: the main agent reaches for the wrong skill or tool, or none. It is caught by one plain task per domain plus a few asks loose enough to belong to two domains, graded on the outcome.